To read an invoice without searching through email, a Claude Pro, Max, or Ultra subscriber who purchased on the web can open it directly from the Claude account. Any invoice can be reached this way, and clicking "View" beside an invoice opens it. The place to look is the Invoices section, found under Settings > Billing at claude.ai/settings/billing.